**What Claude does with a `tool_result` marked `is_error: true`**

A `tool_result` block with `is_error: true` tells Claude that the tool call it requested has failed. Claude receives both the flag and the error text, and it can then retry with corrected input, ask the user for clarification, or explain the limitation. In a Claude API calendar example using `claude-opus-5-6`, an all-hands with 15 invitees fails with "Too many attendees (max 10)". The expected reply says that the calendar allows only 10 attendees per event, then offers to split the meeting into two sessions or asks which 10 people to prioritize.